**Rewinding did not bring the old text back**

Tomás, a technical writer, let Claude Code swap an old product name for a new one in a help file with an in-place shell replacement. He changed his mind and ran `/rewind`, but the file kept the new name.

The command Claude ran was `sed -i`, for example:

```bash
sed -i 's/OldName/NewName/g' help.txt
```

Claude Code 2.1.309 (October 22, 2026) changed how `sed -i` is handled. It began getting the standard Bash permission prompt and running as written, in place of the simulated file-edit preview it had shown before. As a result, a `sed -i` edit is treated like other Bash edits and is no longer restored by `/rewind`. On that version, Tomás reads the command in the Bash prompt before approving it, because `/rewind` will not undo the change afterward.